**Which filter names do I need to search and replace when porting Claude Enterprise report queries to the new usage and cost endpoints?**

Very few. Filter and dimension names and values carry over from the Claude Enterprise reports to the Usage and Cost Analytics API (beta), with two exceptions.

The `user_ids[]` filter becomes `actor_ids[]`, and it takes the same tagged `user_...` IDs you already have. The `product` value for Claude Tag usage changes from `"claude-tag"` to `"claude_tag"`. That second change affects code that reads responses; on the request side, `products[]` accepts either spelling, so an existing `products[]=claude-tag` filter keeps working. Separately from filters and dimensions, the time-bucket parameter is renamed from `bucket_width` to `time_bucket_width`.